Test portals and new accounts in HubSpot can legitimately hold 0 tickets, and a warning about that count creates noise and erodes trust. Telling the owner "HubSpot returned 0 tickets. Check your connection or permissions." is therefore the wrong response. The right one is to write `HubSpot tickets: 0` in the report's Sources section and carry on, raising a connector problem only when authentication itself fails. This instruction to Claude comes from the review-reputation skill in Anthropic's Small Business plugin, published on GitHub in anthropics/knowledge-work-plugins.